# Questions about confirming a Google Cloud KMS key in Claude

A customer-managed encryption key (CMEK) is a key from your own cloud account that Claude uses to protect your data. These answers concern keys in Google Cloud KMS.

**How do I know Anthropic is really using my key on Claude Platform?**
Look in your cloud provider's audit log. Once the key attached to a workspace has taken effect, Anthropic's calls to it are recorded there. Cloud Logging captures them when Cloud KMS Data Access audit logs for Data Read and Data Write are enabled, and you have to enable those yourself.

**What can I check before attaching it?**
Use **Verify** next to the key in the Claude Console's **Encryption keys** list. **Connected** means the check passed, while **Connection failed** means it didn't.

**Why does the add dialog show an Organization label?**
It's the label your key needs. Verification is rejected for any key lacking `anthropic-org-<ORGANIZATION_UUID>` with the value `true`, where the placeholder is your lowercase Anthropic organization ID.

**Where does that comparison happen on Claude Enterprise?**
In claude.ai, go to **Organization settings**, then **Data and privacy**, and find **Encryption keys**. Click **Add key**, give it a **Display name**, choose **Google Cloud KMS**, select the checkbox saying you've read the CMEK documentation, and click **Continue**. The next step displays the **Organization label**. Check your key against it, paste the key's full resource name into **Key resource name**, and finish with **Add**.